Critical areas of a codebase can get human approval independently of Claude's pull request review crew. The crew's CI README, in `pr-review-crew` of anthropics/claude-quickstarts, points out that this option exists for repositories owned by an organization: a team can be asked to approve changes on selected paths through a ruleset's "Required reviewers" rule.